Optilogic scores risk across a supply chain network, according to its Claude Marketplace listing. The risk types named are single-source dependencies, concentration of demand, facilities or suppliers, geographic exposure, capacity, and transport-time risk. The stated purpose of the scoring is to let users know where to focus before a disruption occurs.